The only developer at a ski and snowboard rental business has been asked for an assistant that helps visitors put together a gear package. She has found Claude for commerce, the open-source blueprint with a shopping agent and a merchant agent built on Claude, and wonders whether she must rewrite it line by line.

She has two routes. The first is the Claude Code plugin that ships with the blueprint, which reads the cloned repository as its reference and builds an agent against her own systems. The second is adapting the reference by hand: she implements the shopping backend interface over her services, switches off missing systems with the configuration flags, and sets the brand name, assistant name, and voice.

On either route, the blueprint is a reference implementation to fork and adapt, not a supported product or hosted service.